**Q: Our customer-facing Claude Managed Agents client has a custom tool that takes about ten minutes and another set to `always_ask`. Can the SDK's session tool runner handle this?**

Both tools point away from it. The session tool runner, available in the Python, TypeScript and Go SDKs, executes custom tool calls for you. For a client that real users depend on, use it only if no call needs approval.

Start from the reference custom tool loop, provided for Python and TypeScript, in these cases:

- calls go through approvals (`auto` or `always_ask`)
- calls run longer than the runner's 325 seconds (Go's `ToolTimeout` changes that limit)
- you write in a language other than Python, TypeScript or Go

If the session starts workflow runs, use a loop that follows runs.